To hand Claude a prompt from Java and collect the answer later, label the request, give it a model, a token limit and a user message, and submit it as a batch. The call returns a handle carrying the batch's `id()` and its `processingStatus()`. That handle is a `MessageBatch`, and the Anthropic Java SDK method that produces it is `client.messages().batches().create(...)`, part of the Message Batches API.

```java
import com.anthropic.models.messages.batches.BatchCreateParams;
import com.anthropic.models.messages.batches.MessageBatch;

BatchCreateParams.Request request = BatchCreateParams.Request.builder()
    .customId("essay-12")
    .params(BatchCreateParams.Request.Params.builder()
        .model("claude-opus-5-6")
        .maxTokens(16000L)
        .addUserMessage("Outline the history of the telescope")
        .build())
    .build();

MessageBatch batch = client.messages().batches().create(
    BatchCreateParams.builder().addRequest(request).build());
```